# Code review: classifying Claude Code worktree resume refusals

This Python helper belongs to a wrapper that resumes Claude Code sessions with `claude -p` and `--output-format stream-json`. The sessions ran in git worktrees, which are isolated checkouts. `result` is the `result` message from stdout, parsed from JSON into a dictionary.

**Submitted version**

```python
def classify(result):
    text = " ".join(result.get("errors", []))
    if "could not verify worktree" in text:
        return "unverified"
    return "refused"
```

**Comment 1.** Reading stdout is right. A worktree-resume refusal arrives there as a `result` message with subtype `error_during_execution`, and its `errors` array repeats the error text. Keep that text for the log. The caller must still cope with getting no such message, because Claude Code before v2.1.260 produced none for these refusals.

**Comment 2.** Matching strings is unnecessary, and the final line labels every other failure as a refusal. Branch on `startup_failure_reason`.

**Revised version**

```python
def classify(result):
    reason = result.get("startup_failure_reason")
    if reason == "worktree_unverified":
        return "unverified"
    if reason == "worktree_resume_refused":
        return "refused"
    return "other"
```

**Comment 3.** `worktree_unverified` accompanies `Error: could not verify worktree <path> for this resume, so the resume was aborted...`, the non-interactive form of the interactive `Could not verify` message. `worktree_resume_refused` covers two errors: `cannot resume into worktree`, and `Error: ...The worktree binding is kept.`, which corresponds to `Could not re-enter`. The field alone doesn't separate those two. In all three cases Claude Code has refused the resume and stopped.

**Comment 4.** The field didn't exist before v2.1.274. On an older version the revised function returns `"other"` even for a worktree refusal, so state the minimum version next to the function.